Merchant engagement and retention tracking, interviews with merchant partners, and tests of technical capability and real-world business impact made up the process by which Grab compared multiple AI models. The evaluations centered on the GrabMerchant AI Assistant use case, the super-app's advice tool for merchants. Claude models performed best for Grab's requirements, according to Chris Collard, Product Manager at Grab, whose statement in Anthropic's case study refers to Claude models without giving versions.